"Stacked-vendor accountability" is a check in the vendor-ai-review skill of Anthropic's claude-for-legal repository. It has Claude determine which kind of vendor is on the other side: the model provider itself (e.g., Anthropic, OpenAI, Google, Meta), a deployer of someone else's model (e.g., a SaaS wrapper of Claude, ChatGPT or Gemini), or a reseller of infrastructure-hosted foundation models (Anthropic-on-Bedrock, Claude-on-Vertex, OpenAI-on-Azure). With a deployer or reseller, two vendors' terms are in play: the contract under review and the upstream model provider's terms. The skill says, "Do not review the two contracts in isolation."